**Q: Writing a seminar paper on AI safety testing. Should I cite the Claude Opus 5.6 launch post for its evaluations?**

Cite the system card instead. For Claude Opus 5.6, the system card is the document that holds the model's safety evaluations and the decisions about its deployment. It is on anthropic.com at https://www.anthropic.com/document/claude-opus-5-6-sonnet-5-6-system-card. The launch post is a different item on the same site: it is the announcement of the model, found at https://www.anthropic.com/claude-opus-5-6-and-sonnet-5-6. The two addresses look alike because both name Opus 5.6 and Sonnet 5.6, so check that your citation ends in `system-card`. Keep the announcement for references to the launch itself; Claude Opus 5.6 was released on December 21, 2026.